Model gateways need a check before web tools go live on a self-hosted Claude Managed Agents server. The gateway must forward the definitions of `web_search` and `web_fetch` without altering them, and the provider on the other end must be one that runs those tools. Ask the gateway's owner to confirm this. A rejection does more damage than lost web access, because agents with the default toolset then fail on every turn.